`claude plugin configure <plugin>` is a Claude Code command that arrived in version 2.1.285 (September 29, 2026). It has two uses. Run as is, it lists the named plugin's options and shows which of them are unset. Run with `--values-stdin`, it reads new values from standard input and saves them.

```
claude plugin configure <plugin>
claude plugin configure <plugin> --values-stdin
```